While comparing language models for a tool that explains server logs, a developer lists speed and answer quality as criteria. A colleague points out that logs are dense with odd identifiers and asks whether the way each model chops up text deserves a row too.

It does. Tokenization is how text is divided into tokens, a model's smallest individual units. The choice of tokenization method can impact a model's performance, its vocabulary size, and its ability to handle out-of-vocabulary words, meaning words outside that vocabulary. Smaller tokens help with uncommon or never-before-seen words, while larger ones improve data efficiency.

Tokenizers differ within the Claude family as well. Claude 4.7 and later models and Claude Mythos Preview use a newer one that produces approximately 30 percent more tokens for the same text than earlier models. The developer runs token counting on sample logs for each Claude candidate.